**Q: My Claude API agent sends a long list of tools with each request. I only marked the system prompt for caching, so I guess the tools are left out?**

They're included, provided the marker is on the last system text block. The Claude API renders `tools` first, then `system`, then `messages`, and a `cache_control` breakpoint caches the rendered prefix up to its position. Since the tool definitions come ahead of the system prompt, this one marker caches both together:

```json
"system": [
  {"type": "text", "text": "<agent instructions>", "cache_control": {"type": "ephemeral"}}
]
```

The same ordering has a cost. Your tools are part of the prefix that must match byte for byte, so a different tool in the list invalidates this breakpoint, even when the system text hasn't changed.